Omar is building an admin screen for a property management company's agents. After each save he makes a second request to refresh the display, because he assumed that saving returns only a success flag.

The 200 response of Update Agent in the Claude Managed Agents API (`POST /v1/agents/{agent_id}`, beta) already contains the agent object. It identifies the agent with `id` (such as `agent_011CZkYpogX7uDKUyvBTophP`), `type: "agent"` and `version`. The configuration appears in `name`, `description`, `system`, `model`, `tools`, `skills`, `mcp_servers`, `metadata`, `multiagent` and `execution_identity`. The fields `created_at`, `updated_at` and `archived_at` complete the object.

Omar's screen can render from this response. His code should tolerate nulls, since fields such as `archived_at` and `multiagent` can come back as null. The `model` field can be an object, with the model string, for example `claude-opus-5-5`, under `id`.